`CreateBatchInference`, `GetBatchInference`, `ListBatchInferences`, `CancelBatchInference` and `DeleteBatchInference` are the batch processing IAM actions on Claude Platform on AWS. `CreateBatchInference` authorizes `POST /v1/messages/batches`, and `ListBatchInferences` authorizes `GET /v1/messages/batches`. For a single batch, `CancelBatchInference` covers `POST /v1/messages/batches/{id}/cancel`, `DeleteBatchInference` covers `DELETE /v1/messages/batches/{id}`, and `GetBatchInference` covers reading it and its results.